The `container` request parameter tells the Claude API which code execution container to use. In a manual tool-use loop, once any response includes a `container`, pass the most recent `container.id` received as `container` on every later request, `pause_turn` resumes included. Responses get a container from code execution, and that covers the web tools' dynamic filtering too. In Python, with `container_id` holding the last ID:

```python
response = client.messages.create(
    model="claude-opus-5-6", max_tokens=16000, messages=messages,
    tools=tools, container=container_id,
)
```